To keep a podcast-transcript cleanup agent moving, a developer wrote a loop that resends "keep going" whenever Claude Fable 5.2 quits after a failed tool call. A system prompt instruction addresses the stopping directly. These lines come from Anthropic's suggested "Finishing work" text:

```text
# Finishing work
Please avoid stopping while you still owe work the user asked for. Be persistent and do not stop unless needed.

While status notes are welcome, as is clarifying with the user on open decisions, carry on with work that does not depend on the user's answer without unnecessary stops.

If you notice yourself inviting the user to redirect you or offering to wait, instead proceed on the next part of the task. You may meet ordinary obstacles like errors, timeouts, locked files, empty results or failing tools. Diagnose them first, and when they are not real blockers, work through them with the access you have (wait and retry, fix the request, use another tool or source) rather than stopping unnecessarily.
```

The full text also tells the model to leave deliberate blockers alone, and it ends with a sentence that should stay: "This does not override the need for confirmation on risky or destructive actions." Add the text in new conversations only, because resuming a stored conversation after changing `system` can fail the prefix check on Claude Fable 5.2 and return a 400 error.